A grant-writing assistant has its agent revise a draft until it satisfies a funder's checklist. Users see drafts appear, but they cannot tell when a draft is being judged, and they ask whether the app has frozen.

Claude Managed Agents handles this pattern as an outcome-oriented session. The client sends a `user.define_outcome` event, which starts a rubric-graded iterate loop. A grader evaluates the work, and three events report its progress: `span.outcome_evaluation_start`, `span.outcome_evaluation_ongoing` and `span.outcome_evaluation_end`.

The app can display "Checking against the rubric" on the start event, keep the notice up through the ongoing events, and clear it on the end event. They share the `span.*` namespace with `span.model_request_start` and `span.model_request_end`, which mark model inference, so the handler should match the full type name.